**Listing every way a research job can finish**

A developer on a market-research tool is writing cleanup code for long jobs in which an agent fans out over company reports. His first draft assumes a job either succeeds or crashes, and only while it is actively working.

These jobs are workflow runs in Claude Managed Agents (beta), each one an execution of an agent-written program that runs other agents. A running run has five ways to end: the workflow completes, the agent stops it, it fails, its lifetime passes, or the session is archived.

Paused runs matter as well. An idle run can end without ever resuming, for example when the agent stops it or someone archives the session. His cleanup should trigger on the `workflow_run.status_ended` event whichever state the run was in beforehand.